**When terminal preferences don't show up in Slack**

A developer who has tuned Claude Code in the terminal will find that tuning absent when asking `@Claude` for help in Slack. Nothing on their computer is readable from the sandbox where the work runs, which rules out their shell environment, locally configured MCP servers, personal `settings.json` and `~/.claude` directory. Terminal use of Claude Code is unaffected. In Claude Tag, an admin supplies channel-wide replacements for most such settings, and a few simply have no equivalent.